Which Sonnet or Opus models can guide a Claude Sonnet 5.6 executor? From the Sonnet line only Sonnet 5.6 (`claude-sonnet-5-6`) qualifies, so Sonnet 5.5 is out. From the Opus line, 5.6, 5.5 and 5 qualify, while Opus 4.8 and Opus 4.7 do not. Mythos and Fable at versions 5.2, 5.1 and 5 complete the set. These rules govern the advisor tool (`advisor_20260301`), a beta Messages API feature in which the executor runs the task and the advisor gives strategic guidance. Invalid pairs draw a `400 invalid_request_error`.